`token_lifetime_seconds` is a field on an Anthropic federation rule, for example `"token_lifetime_seconds": 600`. In Workload Identity Federation for the Claude API, a SPIFFE workload exchanges its JWT-SVID (a signed identity token) for an Anthropic access token, and this field sets how long that access token lasts. It does not set the JWT-SVID's own lifetime. Renewal of the access token is automatic: the Anthropic SDK refreshes it before expiry.